Before any words of feedback appear, an essay-practice site creates a row for the reply and fills its key with a random string made on the spot. The developer, who calls the Claude API's streaming over raw HTTP, would prefer the identifier that the platform itself assigns.

That identifier arrives first. A Claude Server-Sent Events stream opens with `message_start`, which fires once at the beginning and contains message metadata. Its `message` object holds the `id`, prefixed `msg_`, along with `"type":"message"`:

```
event: message_start
data: {"type":"message_start","message":{"id":"msg_...","type":"message",...}}
```

Two `type` fields appear in this payload. The outer one names the event, `message_start`, and the inner one describes the object, `message`. The site reads `message.id` from the parsed JSON and uses it as the row's key while the text streams in.